Deleting a customer's user profile can leave a platform on Claude Platform with a customer bucket whose activation is refused. Recovery takes a fresh registration: the existing one is deleted, and the replacement uses a new bucket name along with the user profile that the customer has now. The customer also needs a new file and new commands for this Enterprise Frontier Safeguards (EFS) bucket, and the platform takes them from **Finish setup**.